Reuse the trust location you already have when adding your own certificate authority to self-hosted Claude Managed Agents, for instance so the server trusts your SMTP server's certificate. On Kubernetes, other connections can use the current ConfigMap's `ca.pem`, so the certificate is added to that file in the ConfigMap named by `server.trustedCA.configMapName`. On Docker Compose, it joins the file named by `SSL_CERT_FILE` in `.env`. Either way, a server restart follows.